**From a Microsoft Foundry endpoint to the resource name Claude Code expects**

Given the Microsoft Foundry endpoint `https://my-resource.services.ai.azure.com/anthropic`, the resource name inside it is `my-resource`. That short name, without the URL or the host name around it, is what Claude Code wants. It must run from 2 to 64 letters, digits and hyphens, and neither its first nor its last character can be a hyphen. The environment variable that holds this name is `ANTHROPIC_FOUNDRY_RESOURCE`, and Claude Code refuses a URL or host name placed there.